**Why do I now have two `anthropic.messages.create` spans per call, and how do I view only Anthropic's side?**

Once a telemetry destination is registered in the Console, the Claude API emits a SERVER span for each Messages API request, named like the SDK's CLIENT span and parented under it through the `traceparent` header. Filter on `service.name=claude-platform` to see API spans only. Its INTERNAL children show each step:

- `anthropic.model_request`: one per model run, with `gen_ai.usage.*`
- `anthropic.tool_use <name>`: one per server-tool use, such as `web_search` (`anthropic.mcp_tool_use <name>` for the MCP connector)
- `anthropic.compaction`: when context compaction ran, with its own usage

The CLIENT, SERVER and model-request spans report the same usage, so count tokens from one source per request. API spans are in beta and on the Claude API only.